Priya runs IT for a freight brokerage, and a dispatcher tells her that the budget text that used to sit above the message box in Claude Desktop is gone. No error appeared on screen. The brokerage uses Claude Desktop on third-party (3P), and that text is the status line: the first line printed by a program the company installed, turned on with the `sessionStatusLine` key.

Her first stop is the log. On the dispatcher's own device, she opens `main.log` in the logs directory and searches it for `sessionStatusLine`. The matching entries carry messages such as `was not run` or `ended with exit code`, which point to the cause. They don't include the program's output, so Priya can't use the log to see what the program printed. For the program's own error messages, she runs it herself in a new terminal window with Claude Desktop's working directory and `PATH`.